# Questions and answers: sessions created by Claude Code Desktop scheduled tasks

*These answers concern local scheduled tasks, which the Claude Code Desktop app runs on your machine.*

**Does a scheduled run take over the session I'm working in?**
No. Desktop consults the schedule every minute for as long as the app is open, and a task that comes due gets a fresh session of its own. Sessions you started manually are independent of it.

**Where do I see a particular past run?**
Open the task's detail page from the **Scheduled** list in the **Code** tab, find the run under **History**, and click its row.

**Is there a quicker way to reach the newest run?**
The sidebar's session list can include a group named **Scheduled**. It shows a single row per task, and that row leads to the session of the latest run. For older runs, use **History**.

**Why don't I see that group?**
It depends on your layout. With the current layout, you display it through the **Group and sort** menu by selecting **Show** and then **Scheduled**; it begins collapsed, and a click on the heading expands it. With the earlier layout, it sits in the session list without being turned on.

**What can I do once the session is open?**
You can read what Claude did, go over the changes it made, and reply to permission prompts.

**One task waits for me on every single run. Why?**
Check whether it calls an MCP tool flagged `requiresUserInteraction`. A tool with that flag prompts on each call and gives no always-allow option, so the run stalls whenever the tool is called, and you have to answer in the run's session.